A briefing for a capable colleague states the goal, covers the non-obvious steps and explains why each rule exists, without spelling out things the colleague would do unprompted. The same standard, with the model in the colleague's place, is the one Anthropic's single-agent-loop-kit sets for the skill body written when a subagent's knowledge is folded into the main agent.